Metrics through Datadog, alerts through PagerDuty and notifications through Slack come from integration code that the plugin-structure skill's advanced example, in Anthropic's claude-plugins-official repository, stores alongside core utilities (logging, config, auth) and helper utils (retry, validation). All of this reusable code lives in the `lib/` directory of the `enterprise-devops` Claude Code plugin. Settings for each environment and deployment templates meant for reuse are kept separately, in its `config/` directory.